**Capping a bash tool command at 30 seconds in Python**

To stop a command from Claude's bash tool from hanging forever, a Python application can run it on a worker thread and wait for a limited time. Here `session` wraps a long-lived bash process that was launched with `start_new_session=True`, so `os.killpg` with `SIGKILL` reaches the shell and every process the command started.

```python
import concurrent.futures
import os
import signal


def execute_with_timeout(session, command, timeout=30):
    with concurrent.futures.ThreadPoolExecutor(max_workers=1) as pool:
        future = pool.submit(session.execute_command, command)
        try:
            return future.result(timeout=timeout)
        except concurrent.futures.TimeoutError:
            os.killpg(session.process.pid, signal.SIGKILL)
            session.restart()
            return f"Error: command did not finish within {timeout} seconds"
```

The wait happens in `future.result(timeout=timeout)`, and the kill-and-restart path is triggered by `concurrent.futures.TimeoutError`.